**Review comments on a Claude cost-search plan**

The draft plan under review covers a model × effort search, a walk over Claude model tiers and effort levels that seeks the cheapest cell clearing a quality floor. The draft reads: "Top tier excluded. We multiplied its token prices by the token profile from our baseline runs, which used a higher effort than low, and the estimate exceeded the next tier's medium cell."

**Comment 1: effort mismatch.** The cell being projected is a low-effort cell, so the profile must be a low-effort one. Use the tier's prices with the low-effort texture from the round-0 diagnostic on the old model. If that texture wasn't captured, discount the baseline profile by the effort ratio measured in round 0. As written, the estimate runs high by roughly that ratio, and the error pushes toward quietly removing the tier.

**Comment 2: single number.** Even a corrected point estimate can't show that a tier is out of reach. Measured projection errors have been around 2× too optimistic and 2.8× too pessimistic, so test the whole band.

**Comment 3: missing condition.** Moving a tier to the above-grid extension needs two findings together. No in-band projection may put its low cell under the next tier's medium cell, and no measured or reported token-economy evidence may suggest that it closes the gap for this kind of workload. The draft addresses only the first, and incompletely.

**Comment 4: record keeping.** Whatever the revised screen concludes, put the verdict and its supporting basis in the pre-registration.